Sending "Hello" to `claude-opus-5-6` and watching the answer build up, capped at 256 tokens by `max_tokens`, needs no manual parsing of server-sent events in Python. The Anthropic Python SDK supplies the text of the Claude Messages API response as something to loop over:

```python
client = anthropic.Anthropic()

with client.messages.stream(
    model="claude-opus-5-6",
    messages=[{"role": "user", "content": "Hello"}],
    max_tokens=256,
) as stream:
    for text in stream.text_stream:
        print(text, end="", flush=True)
```

The request is opened by `client.messages.stream()`, and the fragments come from `stream.text_stream`.